While prototyping a feature that drafts property descriptions, the founding engineer of a real-estate listings site used her own Claude API key. The prototype shipped, and production still runs on that key. She moves to another company next month, and her teammate wonders whether listings will keep generating.

They won't once she is offboarded. Her key is a personal key, which is linked to her account, and on Claude Platform a personal key stops working when its user is removed from the organization.

The teammate should swap the credential before the removal. A service account key continues to work even if the user who created it is removed, and it stops if its service account is archived. A workspace API key also survives, except in the Claude Code workspace, where keys are bound to their creators. The replacement is created in the Claude Console, because the Admin API cannot create keys.